**Our team prefers a fixed thinking budget, and Claude Opus 4.6 accepted it when we went back. Any reason not to stay this way?**

Two. First, extended thinking, the mode that uses `budget_tokens` with `thinking.type` set to `"enabled"`, is deprecated on Claude Opus 4.6 and Claude Sonnet 4.6. Requests succeed, but rolling back put you on a deprecated setting.

Second, the setting doesn't carry forward. Claude 4.7 and later models, Claude Opus 5.6 among them, return a 400 error for `"enabled"`, so upgrading to one means migrating again: remove `budget_tokens`, set the type to `"adaptive"`, and pick an `output_config.effort` level by comparing levels on your own evaluations. The first request after that change misses the prompt cache.